**Check each tunnel** is a verification routine that you run only when another step of the compromise response for MCP tunnels in Claude Enterprise directs you to it. It covers every active tunnel and examines each one's certificates and tokens. One precondition applies: if an Owner's account could be compromised, that account must be secured before the check begins. The Owner role here means an Owner or a Primary Owner.